The RainFocus connector for Claude, which gives Claude access to RainFocus event data, lists nine tools whose names end in `_load`:

```
get_account_load
get_attendee_load
get_attribute_load
get_attributevalue_load
get_booth_load
get_exhibitor_load
get_meeting_load
get_room_load
get_session_load
```

All nine carry the `get_` prefix and are among the 21 `get_` tools shown on the connector's page in the Claude marketplace on claude.com.